No valid redemption exists for most Claude fallback credit tokens (beta) once the fallback model rejects a setting of the refused request, unless that setting is effort or speed. The advice in that case is to retry without the token. One origin changes the answer. Deleting a rejected `thinking`, `output_config.task_budget` or `output_config.effort` field, with no substitute value, is permitted when the refused request was sent with `server-side-fallback-2026-07-01`.